The `data/` folder of the telecom example in Anthropic's anthropics/commerce-agents repository holds fixture files split by surface. `catalog.json`, `users.json`, `orders.json`, `policies.json` and `memory-seed.json` feed the storefront. The portal is fed by `merchant_metrics.json` (daily base motion), `merchant_subscribers.json` (weekly series per plan, rate card, cohorts), `merchant_inventory.json` (device stock), `merchant_campaigns.json` and `merchant_messages.json`. Sessions and identity are handled by the shared host code in `demo_common/`, where a session id stands for a demo profile or the one merchant.